**Delete some secrets, replace others**

Upgrading self-hosted Claude Managed Agents to 0.20.0 brings two jobs involving secrets. Replacement is one: earlier releases could expose secrets, so find out which ones are affected. Deletion is the other, and its timing is flexible, on either side of the upgrade. Skip it and secret values can stay in the database or secret manager. The items to delete are vaults and credentials that you archived before 0.20.0.